A platform engineer at a game studio has artists and programmers who open Claude Desktop on their laptops and work on a shared build server. She has two goals: decide which machines people may connect to, and make sure the team's hooks are enforced on the server. Her first plan is one configuration pushed to the laptops.

These connections are Claude Desktop's SSH sessions, which run Claude Code on a remote machine. An organization controls them with Claude Code's managed settings, and her two goals need two deployments. To limit where sessions run, she deploys managed settings on the users' computers. To enforce hooks, she deploys managed settings on the remote machine, here the build server. The steps for users' computers apply to people who sign in to Desktop with a Claude account.